`mip_label_name` is the identifier type in the Claude Office add-in's `access_policies` that matches a sensitivity label by its display name. The comparison is character for character: case-sensitive, whitespace included, against the name as the labeling client wrote it in that user's locale. Renaming the label breaks the match. For these reasons the access-policies command of the claude-for-msft-365-install plugin recommends GUIDs, and it reserves names for one case, matching the sublabels of a parent group.